**`thread` and slow async tools in the Claude Messages API**

`thread` puts a Messages API conversation on a message thread, and such threads are short-lived. That limit matters for async tools, where a call keeps running and its result arrives in a later request as a late result. A call that takes minutes can finish after the thread is gone, and the request carrying its late result then gets a 404 error. When most late results would meet this fate, omit `thread` and send the conversation without it.